# Design note: letting CI decide which plugin version members get

**Goal.** Each tagged build of our plugin is uploaded through the Plugins API (Claude Enterprise only), and members receive it only after the pipeline promotes it.

**Where the plugin lives.** A Git-synchronized marketplace accepts no uploads, so the plugin is organization-owned and placed in a `manual` marketplace. We locate it with `GET /v1/organizations/plugin_marketplaces?owner_type=organization&source=manual` and supply its ID as `marketplace_id` when calling `POST /v1/organizations/plugins`. Omitting the field would target the library marketplace.

**Credentials.** The pipeline both reads versions and writes them, so its Enterprise Admin API key carries `read:plugins` and `write:plugins`.

**The first build is special.** Creating the plugin makes that build the served version, the one members receive. Its ID comes back as `latest_version_id`, and we store it.

**Pinning.** A pin fixes the served version until another is chosen. We set it by sending `served_version_id` to `POST /v1/organizations/plugins/{plugin_id}`, even when the named version is already served. If an administrator pinned the plugin earlier in claude.ai, this request sets the pin through the API regardless. Afterward, our uploads are stored and not served.

**Accepted cost.** A plugin can never be unpinned. Every build we want served from then on requires an explicit promotion.

**Per-build rule.** The job notes the current `latest_version_id`, uploads with `POST /v1/organizations/plugins/{plugin_id}/versions`, and inspects `content_scan`, the new version's content scan result.

| `content_scan` | Action |
| --- | --- |
| `null` | Nothing to check; may promote |
| `completed` with `pass` or `warn` | May promote |
| Anything else | No promotion this run; keep the version's ID |

Whether or not it promotes, each run ends by setting `served_version_id` to the version we want served.